**Seeing a finished edit against the whole file in VS Code**

Reviewing Claude's edits in VS Code changed in two ways on December 3, 2026, with Claude Code 2.1.336. For a chat opened from the session list, edits went back to appearing in a diff tab wherever space beside the chat allowed. For an edit that was already complete, the diff editor displayed it with the entire file; that second behavior came from Open diff in the extension's new look.